For an agent whose next step depends on what a tool returns, the Azure-hosted version of Microsoft Foundry has three Opus choices, three Sonnet choices and one Haiku choice outside of beta. The Opus models are Claude Opus 4.8, 5 and 5.5, the Sonnet models are Claude Sonnet 5, 5.5 and 5.6, and the Haiku model is Claude Haiku 5.5. Each supports thinking between tool calls in the Messages API, the feature named interleaved thinking.